The `clear_at` field, set to `"next_user_message"` on a `role: "system"` message, makes a reminder render for one turn of a Claude API tool loop with no later deletion. Deleting would be a history edit, and the prompt cache would miss from that point. The field needs the beta `mid-conversation-system-clear-at-2026-08-21` and has the same model and platform support as mid-conversation system messages: Claude Opus 4.8, 5, 5.5 and 5.6, Claude Fable 5, 5.1 and 5.2, Claude Mythos 5, 5.1 and 5.2, Claude Sonnet 5.5 and 5.6, and Claude Haiku 5.5.

```json
{"role": "system", "content": "Cite the file path for each change.", "clear_at": "next_user_message"}
```